Whether a person gets priority routing for Claude support depends on two conditions. The organization must be on the Enterprise plan, and the person must be an Owner or the Primary Owner. An Enterprise Admin or User does not qualify, and neither does an Owner on a Team plan. The permission is called Prioritized Support routing.